**Q: The Extend plugin for Claude only reads PDFs, right? Half of my files are spreadsheets and Office documents.**

No, it isn't limited to PDFs. According to its Claude marketplace listing, the Extend plugin works with four kinds of input: PDFs, images, Office files and spreadsheets. From those files it pulls three kinds of content, namely fields, tables and line items. Your spreadsheets and Office documents therefore fall within what the listing describes, and images do as well. The PDF-specific capability that the listing names is a different one, filling PDF forms. Extend's tagline in the marketplace, "Turn documents into structured data", summarizes this extraction work, which the listing says is done from chat.